To see which spend limits an organization has through the Claude API, send a GET request to the path `/v1/organizations/spend_limits`. Because this operation is a beta feature, the request has to opt in with the following header line:

```
anthropic-beta: spend-limit-reads-2026-09-26
```

The operation is called List Spend Limits. A Claude Console organization additionally needs early access preview access, which its Anthropic account team handles, before it can list its limits.